**Agents as a new attack surface at Canto**

Once agents can reach a company's systems and data, they open a new attack surface, and once they make real decisions, someone has to know which guardrails apply and who is responsible for them. These concerns were raised by Wain Kellum, who leads Canto, a maker of digital asset management software that runs its own agents on Claude. Asked by Anthropic in a "Voice of the CEO" interview what he was still figuring out, Kellum answered with three items: "Governance, guardrails, and security."